A postdoc in geometry needs to know what she will actually hold when a long attempt stops, especially if the problem turns out not to be fully solved.

After the rounds of a siege run end (siege is a skill of Anthropic's math-proof plugin for Claude Code), the judge subagent writes a self-contained `proof.md`. A worker checks it, and the judge finalizes it. The file has a Status section that says plainly what is and is not proved.

The amount of extra work before finalizing depends on how the rounds went. Unless the goal the run ends on was both proved and checked twice during the rounds, the skill adds extra revision passes and a last wave of full proof attempts before the judge finalizes. The Status section is where she learns which statements were established.